**Q: My Claude Code `tui` setting is `default`, so I figured my background sessions aren't fullscreen either. Is that so, and what does it mean for the diff pane?**

That assumption is mistaken. A background session in Claude Code is fullscreen even where the `tui` setting is `default`.

The `diff` mod, which shows the session's uncommitted changes in a pane, has a narrower rule for opening by itself in such a session: it does so only if you kept the pane open before. Someone who never made that choice does not get an automatic open there. The command itself is unaffected, and typing `/diff` in a background session opens the pane as it does anywhere else.